Before looking anything up on the web, Claude by default shows a Claude for Government user the search it proposes and waits for an answer. Selecting Allow once runs it; the user can also decline. This prompt belongs to web search in Claude Desktop, a way of getting current information that works only when the user's organization has enabled it.